A timer that begins after a request has gone out never sees the upload, and a test on some network other than production's uplink does not reflect the upload time production pays. Both mistakes hide the benefit of a message thread on the Claude API, since that feature works by sparing later calls from sending the whole conversation again. Begin timing ahead of the send, and use the production connection.